**Q: I can't code at all. Did Austin Lau really say that coding isn't required to use Claude Code, and where would he have me begin?**

He did say that. Lau, a growth marketer at Anthropic, is quoted in the company's January 2026 article: "You don't need to know how to code. All you need to know is how to explain your challenge and what you're trying to solve in a very clear, concise manner." For a starting point, he advises thinking through which areas of your work are repetitive or could be automated, and then beginning with "a very, very small and easy thing." His own first Claude Code project was a simple calculator app.